**Skeptical question: isn't the 1.7 caching factor for Claude Haiku 5.5 on Claude Managed Agents just an artifact of expensive long prompts on the uncached side?**

The higher prices weren't confined to one side. The 87 requests over 100,000 tokens paid the higher long context prices in both halves of the ratio, because each request was priced for its own prompt length.

Claude Managed Agents applies prompt caching itself, so Anthropic priced the same recorded requests, from the October 7, 2026 run, in two ways. The numerator charges every input token at the input price and leaves output tokens unchanged. The denominator prices each session alone, with a request's prior prompt as a cache read and its new tokens as a 5-minute cache write. The first cost was 1.7 times the second.